Devon, a paralegal at a hotel group, files each completed assessment of a new AI tool in the team's outputs folder. He wonders which details in those write-ups get compared with the company's AI policy.

The answer is in the policy-monitor skill of the ai-governance-legal plugin, from the GitHub repository anthropics/claude-for-legal. Its sweep mode scans saved outputs for places where the policy lags behind practice. For each AI Impact Assessment (AIA), the skill tells Claude to extract seven things:

- the use case approved
- the AI system description
- the deployment mode, which is assistive, augmentative or automated
- the conditions imposed
- the affected parties
- the vendor used
- any disclosure requirements to affected individuals

The approved practices pulled from each output are then compared against the current policy commitments and the use case registry, which lists approved, conditional and never use cases.